An engineer named Dayo is prototyping a new transport for the Model Context Protocol (MCP). He can't tell whether it must carry requests that a server fires off on its own, and that uncertainty has stalled his design.

His situation matches the reasoning in SEP-2260, the MCP proposal created 2026-02-16 that reached Final status. The proposal considered keeping the ambiguous **SHOULD** wording about server requests relating to a client request. It rejected that choice because the ambiguity blocks future transport implementations and leaves implementers unsure whether standalone server-initiated requests are supported.

Under SEP-2260, Dayo can assume sampling and elicitation requests occur only within a client-initiated request. His transport doesn't need arbitrary server-initiated request/response flows on standalone channels, and request correlation becomes simpler. The operational server-to-client `ping` is excepted from the restriction. For anything changed after finalization, the current MCP specification governs.